The Zoom REST API provides 600+ endpoints, according to the `build-zoom-rest-api-app` skill in the partner-built Zoom plugin of Anthropic's knowledge-work-plugins repository. The skill says these endpoints are for managing meetings, users, webinars, recordings, reports and all Zoom platform resources programmatically. It presents its own content as guidance for building server-side integrations with that API.